**Invite-only provisioning persists after a directory is connected again**

Invite-only provisioning, where admins add users by invitation, is the mode Claude child organizations switch to when removal of the parent's last SSO or last directory affects them. Connecting a directory later doesn't switch the provisioning mode back automatically. A child organization admin must choose SCIM directory sync or just-in-time (JIT) provisioning again in their organization's admin settings. The behavior applies to multiple identity providers, in beta for parent organizations enrolled in centralized management on Enterprise plans and Claude Platform.